**The 4D workflow in AI Fluency for K-12 Educators**

Claude Academy's course AI Fluency for K-12 Educators organizes work with AI around four competencies: Delegation, Description, Discernment, and Diligence. Together they are called the four Ds, and using all of them on one piece of work, from start to finish, is the 4D workflow.

Learners practice each competency separately before they reach "Tying it all together," an 8-minute lesson that combines them. Its video follows a real teaching task through a complete end-to-end 4D workflow, so that viewers see the four competencies operating together on a single job.

The lesson shows that the four Ds play out dynamically. An educator adjusts along the way, returns to something already decided, and corrects course, because real work proceeds like that. A teacher might look over a draft from an AI tool, find it thin, and go back to reframe the request before continuing.

Throughout the workflow, the educator stays in the driver's seat. The course spells out what that position involves with four actions:

1. The educator decides what AI touches.
2. The educator shapes how AI responds.
3. The educator evaluates what comes back.
4. The educator takes full ownership of the final output.

Each action belongs to the person. The AI tool contributes to the parts of the task that the educator assigns to it, and the educator remains the one who judges the result and owns the finished work.